To require approval for each call to a tool on an organization-pushed MCP server in Claude Desktop on 3P (third-party mode), an administrator gives that tool the value `ask`. A scheduled task in the Claude tab will not wait indefinitely under this value: calls left unapproved are skipped after two hours. To take the tool away entirely, the value is `blocked`. Both go in the `toolPolicy` of the server's `managedMcpServers` entry.